**Checking whether a shipped helper gets picked**

Diego distributes a plugin that includes a security-review helper. After each rewrite of its description, he types a sample request, sees whether the helper gets used, records the outcome in a spreadsheet, and moves to the next request.

Claude Code has a command for this. His helper is a subagent, a specialized assistant that Claude delegates to automatically based on the request, the subagent's `description` field and the current context. For a subagent that ships in a plugin, this command measures how reliably Claude delegates to it across realistic prompts:

```bash
claude plugin eval
```

It runs each prompt twice over, with the plugin and without it, and scores the results. Diego can use those scores in place of checking prompts one at a time whenever he changes the description.